Three minutes versus the usual 10-30 minutes is the time comparison a Claude customer case study gives for creating an n8n workflow. The longer range is what manual building normally takes. The shorter figure is the typical time for a first generated version when a user describes the automation in chat to n8n's Claude-powered AI Workflow Builder.